The concierge kiosk in a ski lodge preloads its long instructions once, when the server boots at seven. The first guest walks up forty minutes later, and the reply starts as slowly as if nothing had been prepared.

The startup call was a Claude API pre-warm request (`max_tokens: 0` with a `cache_control` breakpoint), and entries written that way expire like any other prompt cache entry. Their time to live (TTL) is 5 minutes by default, so by 7:40 the entry was gone.

There are two fixes. Staying on the default 5-minute cache means scheduling a fresh pre-warm request at least every 5 minutes. When gaps between guest questions run longer than that, the 1-hour cache duration (`"ttl": "1h"`) is the option to use instead. A pre-warm that finds the prefix uncached is billed as a cache write.